A workplace-systems manager wants AI settings decided centrally, with accounts ready when new staff arrive. Deepgram, the speech-model startup, got there through a hard cutover of the entire company to Claude Enterprise in mid-2026. The setup includes SSO, and retention, tool permissions and MCP allowlists are centrally managed. MCP is the Model Context Protocol, which connects Claude to other systems, and Deepgram's allowlists are scoped to the organization. New-hire accounts are issued automatically before day one. Deepgram's reason for the plan was its own obligations: it handles customer data under HIPAA, SOC 2, GDPR, PCI-DSS and CCPA, so it requires Enterprise licenses where training is off by default and users cannot change that setting.